**The four kinds of research work scientists bring to AI**

Scientists' use of AI clusters around a small number of activities. Anthropic's report on how researchers use Claude found that four of them together account for about 80% of research sessions on Claude: coming up with ideas, gathering data, analyzing data, and writing. The Claude Academy course AI Fluency for Scientists (beta) presents this finding early, in the part called "Lay the groundwork."

To show what collaboration can look like, the course describes a sequence of turns between a scientist and an AI:

1. The scientist notices a gap or a surprising result.
2. The AI suggests possible explanations.
3. The scientist drops the weak ones and adds what only they know.
4. The AI argues against the scientist's favorite.
5. The scientist chooses the question worth pursuing.

These turns are examples. They are not data from Anthropic's report and should not be cited as a finding. In this sequence the scientist takes three of the five turns, including the first and the last.

"Lay the groundwork" places this material inside a piece of planning advice. Before giving an AI your work, develop a plan that covers two things: how you will collaborate with it, and what data you feel comfortable sharing with it. Learners finish this part of the course with an understanding of different approaches to collaborating with AI and with their own rules for what they want to share.